"Does this connection cover only policies, or the rest of our records too?" asks a program manager whose team keeps many kinds of records in one platform and is deciding whether an integration with Claude is broad enough to be useful.

The Drata listing in the Claude marketplace answers the question of scope. According to that listing, Drata's MCP (Model Context Protocol) server allows automating all aspects of GRC, short for governance, risk and compliance. The listing says it covers the full lifecycle of eight kinds of records: controls, policies, risks, evidence, frameworks, vendors, personnel and devices. It also says this automation happens directly inside the Drata platform. Policies are therefore one area of eight. The manager can check the claim against the tool names shown at claude.com/marketplace/plugins/drata.